The `mappings` block in the Python `ElasticsearchBM25` class, part of the Claude Cookbook guide "Enhancing RAG with contextual retrieval" (September 13, 2024), defines five Elasticsearch fields for each chunk. `content` (the raw chunk) and `contextualized_content` (its generated context) are searchable `text` fields with the `english` analyzer. The other three fields identify the chunk and carry `"index": False`.

```python
"mappings": {
    "properties": {
        "content": {"type": "text", "analyzer": "english"},
        "contextualized_content": {"type": "text", "analyzer": "english"},
        "doc_id": {"type": "keyword", "index": False},
        "chunk_id": {"type": "keyword", "index": False},
        "original_index": {"type": "integer", "index": False},
    }
},
```